Finding, comparing, and hiring agencies and consultants from within Claude is the job of a marketplace listing that comes with five tools. Their names are `recommend_service_providers`, `get_provider_info`, `get_service_provider_reviews`, `instant_vendor_quotes`, and `send_message_to_provider`. This set of tools appears on the Claude marketplace listing for Clutch.co, which offers data on business-to-business service providers.